To pick out which comments on a pull request could come from PR Steward, the Claude Code agent that addresses review feedback and failing checks, look at the account that posted them. On github.com, PR Steward's comments appear under the account that belongs to the Claude GitHub App. The name of that account is `claude[bot]`.